**Someone told me Postman got Claude into production through Bedrock in just hours. True?**

That matches Anthropic's case study. Postman integrated Claude through Amazon Bedrock and went from model evaluation to a production-ready integration in hours, with no infrastructure rebuild required. CEO Abhinav Asthana explained the speed by pointing to what Postman already had running: "We were already using Opus 4.6, and Sonnet shares much of the same capability profile, so adding it didn't require rebuilding anything." He added that once the team made the call, getting up and running was "a matter of hours, not weeks."